**Q: My text-adventure game runs on Claude Opus 5.5 through the Claude API, with a long cached chat. When the player enters a new area, how do I hand the model the new world state without blowing the cache?**

Append it to `messages[]` as a message with the `system` role:

```json
{"role": "system", "content": "The player is now in the flooded cellar."}
```

Prompt caching is a prefix match: a change at one point invalidates everything after it. This message lands behind the existing history, so the cached prefix stays as it was. The same move works for mode switches and updated context.

Claude Opus 5.5 accepts these mid-conversation system messages with no beta header, though support also depends on your platform. Put the message after the player's `user` turn, either last or followed by an `assistant` turn.